A team runs the Anthropic SDK for Rust against a cloud platform, on a machine where an Anthropic key is also set for other work. Their operations engineer asks whether that key could be sent to the cloud provider, and what happens if code reaches for a resource the platform lacks.

The Claude SDKs' shared rules, in the CLAUDE.md of anthropics/anthropic-sdk-rust, address both. A platform client never sends a first-party credential to the platform's host. First-party credentials are `ANTHROPIC_API_KEY`, `ANTHROPIC_AUTH_TOKEN` and a profile. A resource that the platform doesn't serve is left off the client's type, or fails with an error that says so. In the Rust crate, each cloud platform is a module under `platforms` with its own `Client`, behind a cargo feature.